**Honk (Spotify)**

Honk is a background coding agent that Spotify built, and it runs on the Agent SDK. How the company built it was one of the topics of a Code with Claude session in London, where Niklas Gustavsson, Spotify's Chief Architect & VP of Engineering, talked about Spotify's bets on developer experience for agents.